A volunteer coder for a community theater has agreed to automate the box office inbox but has never written a prompt. Two evenings of rewording the opening sentence have produced nothing usable.

Claude can write the first draft. The Claude Cookbook includes a metaprompt recipe, a notebook that a developer can use to have Claude draft a prompt, and it applies to ticket classification prompts. It is available at:

```
https://colab.research.google.com/github/anthropics/claude-cookbooks/blob/main/misc/metaprompt.ipynb
```

The result is a draft, so the volunteer should check it against what a strong routing prompt includes: a place for the text of the request, a clearly defined role for Claude as a classification system, the list of valid intent categories, a few examples, and format instructions asking for a one-sentence summary in `<summary>` tags followed by the label in `<intent>` tags.